**Which token a Zoom Meeting SDK Web join needs**

Meetings inside your own Zoom account can be joined with the Zoom Meeting SDK for Web without any token. For other meetings, the Zoom plugin in Anthropic's knowledge-work-plugins repository separates two cases: bots present an App Privilege Token (OBF), while for users the app obtains their ZAK token. An app that tries an outside meeting without authorization, or that sends no OBF or ZAK token, has its join treated as anonymous and refused. The error it receives is 4012, NOT_ALLOW_ANONYMOUS_JOIN.